The RTMS WebSocket connection is the single entry point of the example AI pipeline architecture in the Zoom plugin's AI Integration use-case guide. That plugin is a partner-built Claude plugin in Anthropic's knowledge-work-plugins repository. RTMS refers to Zoom's real-time media streams. In the example design, everything the pipeline processes arrives through this one connection, which divides into three streams: an audio stream, a video stream and a transcript stream.